**Q: A big share of our connector calls land in "unclassified". I assumed every MCP tool had to declare whether it's read-only, so is something misconfigured?**

Not necessarily, because the read-only annotation is optional in the MCP spec. It is also discarded when connector access controls are active. For those two reasons, unclassified calls are common in the Claude API's Get Connector Usage response (`GET /v1/organizations/analytics/connectors`, Claude Enterprise plan, `read:analytics` scope).

`unclassified_call_count` is the number of connector tool calls on the requested day with no trusted read-only annotation. It shows how much of the day's classified activity the read/write split actually covers, so read it next to `read_call_count` and `write_call_count` before drawing conclusions from those two. It counts calls, not distinct users.